Rosa leads an engineering enablement team and must show which of its Claude Code skills carry the most work. Most of her developers stay inside their seat allowances, so overage spend makes every skill look idle.

The better field is `attributed_list_price` in the Claude API's Get Skill Usage response. It is the list-price (rate-card) value of the member requests attributed to the skill, and it reflects usage value regardless of how the usage was funded. Seat-covered usage counts, unlike in `estimated_overage_spend`. With a Claude Enterprise plan and a `read:analytics` API key, she can rank skills by it:

```http
GET /v1/organizations/analytics/skills?date=2026-06-02&order_by=attributed_list_price
```

Her slides should not label the result as money paid. The amount is undiscounted and does not tie to billed spend or to the organization's spend reporting. It arrives as a decimal string in cents for USD.